**Matching the task to the use: a guide to Stairwell's three applications of Claude**

Security teams can collect vast amounts of data about potential threats, yet they struggle to quickly identify and act on the most critical issues. Anthropic's case study of the cybersecurity company Stairwell makes this observation, and Stairwell's VP of Engineering, Ben Smith, said that the company's "number one problem is simplifying and summarizing complex data." Stairwell applies Claude in three ways, each suited to a different input. The Claude model version is not named in the case study.

**When the input is a detailed technical report on suspicious file behavior,** the use is Threat Analysis. Security analysts have Claude convert the complex findings into clear, actionable summaries.

**When the input is raw security data,** the use is Security Reporting. Claude turns the data into accessible reports that help teams understand and respond to threats quickly.

**When the work concerns Stairwell's own code,** the use is Code Intelligence, which covers internal code generation and codebase search. The case study credits Claude's large context window, the quantity of text that the model can take in at once, with letting the team search and understand its extensive codebase more effectively. Smith called that window "so much larger" and said that API responses of probably 30,000 to 40,000 characters could simply be pasted into Claude.

**On how to phrase a request,** Stairwell's experience favored brevity. The case study reports that other AI models required complex prompting and detailed guidance about data structure and fields to extract, whereas Claude delivered better results with simple instructions. Smith named the best prompt for Claude as "Can you summarize this for me?"